Keiko leads the server team at a property management firm. The front-end group is adding calling to the tenant support tool, and she needs to know what her team's service must connect to before she can estimate the work.

According to the phone skill in the partner-built Zoom plugin for Claude, found in Anthropic's knowledge-work-plugins GitHub repository, the backend API layer of a Zoom Phone integration has two connections. One goes to the Zoom Phone REST APIs, which cover call history, call handling and contacts. The other is a webhook endpoint, the address at which the backend receives `phone.*` events. Keiko's estimate therefore has two parts: code that calls the REST APIs for history, handling and contact data, and a webhook endpoint that accepts events whose names begin with `phone.`.